The Claude API's Get Activity Summaries endpoint (`GET /v1/organizations/analytics/summaries`, beta) fills its `data` array with one entry for each day in the requested range. The range includes `starting_date` and excludes `ending_date`. Each entry is a `BetaAnalyticsSingleDayActivitySummary` object, and entries are sorted ascending by date, so the earliest day comes first. The endpoint serves Claude Enterprise organizations and needs an API key with the `read:analytics` scope.